**The observe-refine-test cycle for existing Agent Skills**

The observe-refine-test cycle improves an existing Agent Skill based on real agent behavior. Give a Claude instance with the Skill loaded (Claude B) actual tasks, not test scenarios. Note where it struggles, succeeds or makes unexpected choices. Share the current `SKILL.md` and those observations with the authoring instance (Claude A), then review and apply its refinements. Test again with Claude B on similar requests, and repeat as new scenarios appear.